Two backlog items in the Bubble editor, the Notes panel and the style variables subtab, had stalled because the migration they needed was not considered worth the effort. That work meant moving the frontend from jQuery to SolidJS and implementing new designs. Bubble's engineers eventually did it and shipped the result, using Claude Code.